**The sublease index-summary prompt**

The index-summary prompt in the Claude Cookbook's Summary Indexed Documents example (Python, sent to `claude-sonnet-5-5`) produces the short summary by which a sublease agreement is later ranked. It points Claude at six aspects: parties involved, property details, term and rent, responsibilities, consent and notices, and special provisions. Each aspect is written as bullet points inside its own XML header, and anything the agreement does not explicitly state is noted as "Not specified". The prompt shows this format sample:

```
<parties involved>
- Sublessor: [Name]
// Add more details as needed
</parties involved>
```